**Where do my users' tokens go?**

*Each of my customers has their own GitHub, Linear and Slack tokens. What does Managed Agents give me for storing them separately?*

Put them in vaults. In Managed Agents, a vault is a per-user container of credentials. You register it once, and from then on you reference it by ID on every session that you create for that user. Because each end user has a vault of their own, one person's GitHub, Linear or Slack tokens stay isolated from everyone else's. In the Python SDK, vaults are created with `client.beta.vaults.create`, and a session references one through `vault_ids=[vault.id]` on `client.beta.sessions.create`.